The Twelve Data connector for Claude can calculate 100+ technical indicators. Its Claude marketplace listing names ten of them: RSI, MACD, Bollinger Bands, EMA, SMA, ATR, Stochastic, Ichimoku, SuperTrend and VWAP. The list ends with "and more," so those ten are examples from the larger set and not the connector's full range of indicators.